Every version of a Claude-powered app tested during eval hill-climbing counts as a variant: the unmodified one in `baseline/`, and each edited one in `v1/`, `v2/` and so on. All variants record their results the same way. An eval of 30 cases at 3 reps (repeat runs) gives 90 JSON objects per variant, one for each combination of case and rep, in `results.jsonl`. The per-variant header is kept separately in `summary.json`.